**Worked example: removing a departed member's Plugin**

An administrator at a Claude Enterprise organization has decided to delete a Plugin whose owner left the company. The Plugin sits in a `manual` marketplace, the only kind whose Plugins can be deleted through the Delete Plugin endpoint of the Claude Plugins API. (The API is unavailable to Claude Platform (Claude Console) organizations and to organizations with HIPAA readiness enabled.) The owner's departure is no obstacle, because the endpoint also handles Plugins of former members.

The request needs one path parameter, the string `plugin_id`. Plugin IDs carry the prefix `plugin_`, and this one is `plugin_01JyHfbRkZvD1gW7oTqXc3Ne`. With an Admin API key that has the `write:plugins` scope stored in `ANTHROPIC_API_KEY`, the administrator runs:

```bash
PLUGIN_ID=plugin_01JyHfbRkZvD1gW7oTqXc3Ne

curl https://api.anthropic.com/v1/organizations/plugins/$PLUGIN_ID \
    -X DELETE \
    -H 'anthropic-version: 2026-10-21' \
    -H "Authorization: Bearer $ANTHROPIC_API_KEY"
```

The API replies with status 200 and a `DeletedPlugin` object:

```json
{
  "id": "plugin_01JyHfbRkZvD1gW7oTqXc3Ne",
  "plugin_id": "plugin_01JyHfbRkZvD1gW7oTqXc3Ne",
  "type": "plugin_deleted"
}
```

The ID shows up twice. For the team's records the administrator copies it from `plugin_id`, since `id` is a deprecated field whose value always equals `plugin_id`. Any script written later to parse this reply should use `plugin_id` too.

Because the Plugin was member-owned, its shares are now withdrawn and the owner no longer has it. All of its versions are permanently gone. Had the Plugin belonged to the organization, its installation settings would have been deleted with it.